**Reading a Claude Tag Slack workspace through the Claude API**

The Claude API has a beta endpoint, Get Slack Workspace, that returns one Slack workspace connected to Claude Tag together with its settings. Its route is `GET /v1/organizations/claude_tag/slack_workspaces/{id}`.

The response is a `BetaClaudeTagSlackWorkspace` object. This type describes a Slack workspace that the organization has connected, either the workspace itself or through the Slack Enterprise Grid that it belongs to. The object carries one of two views of the settings, and the optional boolean query parameter `include_inherited` chooses between them.

The first view is the stored one, returned when `include_inherited` is `false` or absent. Here `settings` holds only what the workspace itself stores. A null value in this view means that the setting is not set on the workspace and is inherited.

The second view is the applied one, returned for `include_inherited=true`. In it, `settings` holds what applies in the workspace once the organization's Slack defaults are taken into account, and every member of `sources` names the level that a value comes from. Producing this view depends on reading the settings levels involved. If a level could not be read, the request fails with HTTP 503 instead of resolving against it.

Both views include the `sources` object, which names the settings level behind each value. Seeing where values come from therefore does not require `include_inherited`. The parameter is needed when the caller wants `settings` to show the values that take effect in the workspace.